**Design review: a two-cluster MCP tunnel for Claude Enterprise**

A platform team proposes running one Claude Enterprise MCP tunnel from two clusters so that it keeps serving if either cluster stops. Each cluster gets an install of the tunnel stack through the Helm chart. The plan reads:

- Both clusters reuse one connect token, stored in a `tunnel-connect` Secret.
- Each cluster gets a setup token, stored in a `tunnel-setup` Secret.

**Comment 1: split the connect token.** The plan shares the credential that should be separate. Issue a distinct connect token to each install. If one cluster is retired later, an Owner can find its token by name on the tunnel's page and revoke it, and the other cluster keeps its connection. With the shared token, the team would have to hold on to it through the removal and replace it afterward on the surviving cluster.

**Comment 2: reconsider the setup tokens.** Here the plan separates something better shared. Using a setup token for an install adds a certificate authority (CA) to the tunnel, so two setup tokens on two clusters produce two CAs. That is the most a tunnel can hold, and it would leave the team without space for a new CA when a replacement is needed.

**Requested change.** Use the team's own CA in both clusters, which is the best practice for multi-cluster tunnels because it preserves room for a CA replacement. On Helm, the Secret for your own CA is `tunnel-ca`, and the one for your own server certificate is `tunnel-tls`. The revised plan has two connect tokens and one shared CA.